Matillion, a data integration company, had several reasons for selecting Claude, according to Anthropic's case study, which names no particular Claude version. One was strong reasoning and tool-calling: in Matillion's evaluation Claude selected the right tools and sequenced complex operations. Another was stable performance across model versions, which meant Matillion could upgrade to newer Claude releases without re-engineering its entire prompt architecture. A third was consistent behavior, since the team found it never had to "fight" the model to achieve the outcomes it wanted.